**Q: My `thinking: {"type": "enabled"}` setup worked for ages. After moving to a Claude 4.7 model, every request fails. Did the syntax change?**

The feature changed. That setting turns on extended thinking, which Claude 4.7 and later models don't support. The Claude API answers such a request with a 400 `invalid_request_error`:

```text
"thinking.type.enabled" is not supported for this model. Use "thinking.type.adaptive" and "output_config.effort" to control thinking behavior.
```

Switch to adaptive thinking, which is the `adaptive` thinking type:

```json
"thinking": {"type": "adaptive"}
```

As the message indicates, you then steer thinking behavior through the effort level in `output_config.effort`. Check every code path that still sends the `enabled` type to a Claude 4.7 or later model.